An administrator who wants to keep an organization's developers from using auto mode in Claude Code needs a control that individual users can't override. Managed settings, the configuration that the organization deploys, provide that. The key involved is also valid in user, project and local settings files, but the managed tier is where it does the most good. The entry to deploy is `disableAutoMode`, written as `{"disableAutoMode": "disable"}`.